`BetaClaudeTagWritesNotEnabledErrorDetails` is one of several error-details objects in the beta Claude Tag API, each of which carries its own `error_code`:

```json
{"error_code": "claude_tag_writes_not_enabled"}
```

Others follow the same pattern. `BetaAPIKeyScopeMissingErrorDetails` has `api_key_scope_missing`, `BetaOrganizationLevelScopedAPIKeyRequiredErrorDetails` has `organization_level_scoped_api_key_required`, `BetaClaudeTagCredentialsNotEnabledErrorDetails` has `claude_tag_credentials_not_enabled`, and `BetaComplianceConfigurationRestrictedErrorDetails` has `compliance_configuration_restricted`.